The throttle in a bug bounty triage tool counted usage only for whichever model wrote the final summary, so its tally for the first-choice model ran low. The tool uses server-side fallback, a Claude API beta (header `server-side-fallback-2026-07-01`) that retries a refused request on another model. Its rate limits work per attempt. If `claude-fable-5` declines and `claude-opus-4-8` answers, each model's limits take a share, because a declined attempt still ran. An attempt that a rate limit blocks spends no tokens, yet it is counted as one request.

The fix is a separate counter per model, fed from `usage.iterations`. This Python loop works on the parsed JSON response:

```python
for attempt in response["usage"]["iterations"]:
    tokens_in[attempt["model"]] += attempt["input_tokens"]
    tokens_out[attempt["model"]] += attempt["output_tokens"]
```

An attempt that runs server tools produces more than one entry, so the number of entries isn't the number of attempts.